In a warehouse label-printing agent, Claude asks in a single turn to click a field, type a code, and press a key. The click fails. The developer, who wrote her own loop, isn't sure what to send back for the two remaining calls.

The tool runner in the Claude Python and TypeScript SDKs shows the answer. With the computer toolset (beta, class `BetaAbstractComputerToolset20260801`), once a computer call fails, the runner skips the later computer calls of that turn and answers each one with this text:

```
Not executed: an earlier computer action in this turn failed.
```

A hand-written loop should reply to its skipped computer calls with exactly that string. In her case the typing call and the key call both get it. The wording is specific to computer calls. Skipped browser calls receive a different text, so she shouldn't reuse one string for both toolsets.